An investing-club organiser has seen members get excited over test results that looked too good, and she wants a way to spot the weak ones before anyone takes them seriously. Reports from TextToQuant, a Claude marketplace plugin that backtests plain English trading strategies on real market data, are graded and carry honesty flags. These are warnings attached to a result. The plugin's listing names three of them: zero fees, missing stops and thin sample. TextToQuant's listing gives the reason for the flags as "so a result is never over-trusted." When a member brings in a strong result, the organiser can read the grade and the flags alongside it, and see whether the test ignored fees, had no stops or rested on a thin sample.